"Google Search Console – Automations.app" is a plugin listed in the Claude marketplace on claude.com. It provides 12 skills for working with Google Search Console, and the listing describes all 12 as read-only. According to that listing, the skills cover SEO reporting, click-drop diagnosis, CTR (click-through rate) opportunities, URL inspection, indexing and sitemaps. The listing page offers an "Add to Claude" button.